**Questions and answers: Code Review, workflows and Mods in Claude Code 2.1.353**

*Why might Code Review no longer comment on a type error?*
Version 2.1.353 changed Code Review to stop looking for errors that a compiler or type checker would catch. Anthropic's changelog gives the reason: its comments then focus on bugs that show up when the code runs.

*Can an administrator see the cost of reviewing each pull request?*
Yes. In Code Review admin settings, the cost CSV offers a choice named "Pull request". The file lists every pull request reviewed in the chosen dates on its own row, with a review count and a cost.

*What happens to a workflow when its session restarts?*
In cloud sessions and Remote Control sessions, the workflow can continue by itself after the restart. The changelog names these two session types for that ability.

*Does a resumed workflow repeat finished work?*
Agents that had finished out of order are no longer rerun when a workflow resumes.

*What is an app-only MCP tool?*
It is a tool from an MCP server that is marked with `_meta.ui.visibility: ["app"]`. Tools marked this way stay hidden from the model.

*How can a Mod call one?*
Mods call MCP tools with `$.mcp.call`. Version 2.1.353 added the `{ asApp: true }` option to that call, which allows it to reach app-only tools while they remain hidden from the model.